**Test setup**, the Claude Console check for Enterprise Frontier Safeguards (beta) customer-owned storage on Amazon S3, has Anthropic check your bucket, its key, and the roles for Sealed Safety Data. It doesn't read the permissions or the trust policy of any IAM role. If you created the roles with your own tooling, compare both the permissions and the trust policy of every role with the CloudFormation template yourself.